**Q: Which Zoom Meeting SDK release added the On-Behalf-Of errors, and when?**

SDK v6.6.10, dated November 2025 by the Meeting SDK bot authentication guide in the Zoom plugin from Anthropic's knowledge-work-plugins repository. That release brought error codes specific to OBF (On-Behalf-Of) tokens, the credentials that tie a bot to a particular user who is present in the meeting. The guide shows one code that v6.6.10 and later return when a bot tries to join before the authorizing user has arrived:

```javascript
if (error.code === 'MEETING_FAIL_AUTHORIZED_USER_NOT_INMEETING') {
```

In the guide's retry example, that code triggers a three-second wait and another attempt, while any different error is thrown without a retry.